**From finished params to something a Claude batch accepts (Rust)**

A built `BatchCreateRequestParams` value describes the model, messages and token limit, but it still needs a caller-chosen identifier attached before it becomes an entry for Claude's Message Batches API. The Anthropic Rust SDK combines the two pieces in a wrapper: the identifier goes to `.custom_id(id)` and the parameters go to `.params(params)`. That wrapper type, one per request, is `BatchCreateRequest`.

```rust
BatchCreateRequest::builder().custom_id(id).params(params).build()
```